`/rate-limit-options` is a command you run in the Claude Code terminal to raise or remove your spend limit. It applies on Pro, Max, and Ultra plans, in the situation where you have reached the spend limit but still have usage credits left. Usage credits are what let a subscriber keep working past the plan's usage limit.